Coverage details for electric vehicles have to be in Claude's context if a car insurance chatbot is going to provide them to customers. The same holds for product information in other Claude support chatbots. While listing tasks during planning, a team should note this requirement, since Anthropic's customer support agent guide says it might mean the solution needs a retrieval-augmented generation (RAG) integration.